Automatic lead tracking, consistent follow-up, visual sales pipelines, shared work on customer relationships and less manual CRM administration are the jobs that one customer relationship management product claims to help teams with in its Claude marketplace listing. The intended customers are small and medium-sized businesses that sell to other businesses (B2B). That product is Salesflare, and "simple yet powerful" is the listing's own wording for it.